Kwabena is about to send one reviewer to each route handler in a large API project. He wonders whether every reviewer will process the same tool definitions and system prompt from scratch.

In a Claude Code dynamic workflow, a script that orchestrates many subagents, agents belonging to one run can read each other's prompt cache. Two agents build an identical tools-and-system-prompt prefix when six things match: model, effort level, agent type, tools, output schema, and working directory. An agent that starts after such a sibling's response has begun reads the sibling's cache on its very first request.

So he keeps those settings uniform and varies only the file being audited:

```javascript
const audits = await pipeline(found.files, file =>
  agent(`Audit ${file} for missing authentication checks.`, { label: file }),
)
```

Here `found.files` is the file list, `pipeline()` runs one agent per item, and `agent()` spawns each subagent.